Tomás is reviewing a junior colleague's pull request. The code fetches the organization's Slack workspaces and handles exactly four failure cases, each matched by name. Anything else falls through and is treated as success.

The call is List Slack Workspaces, a beta Claude Tag method in the Claude API (`GET /v1/organizations/claude_tag/slack_workspaces`). Its four specific codes, found in the body's `error.details.error_code`, are `api_key_scope_missing`, `claude_tag_writes_not_enabled`, `compliance_configuration_restricted` and `organization_level_scoped_api_key_required`, all with status 403. Those four are only part of what can go wrong. Like any Claude API method, this one can also return the general HTTP errors. It has other failures too: with `include_inherited=true`, the request fails with 503 rather than resolve against a settings level that could not be read.

Tomás should ask for a catch-all branch that treats any non-success status as a failure and logs both the status and the body.